While editing a public health report, Samir sees a note appear in Claude Desktop that starts with **This conversation is long**. He stops typing, afraid he has hit a wall, and begins copying his draft into a separate file in case the chat is about to close.

He doesn't have to stop. On Claude for Government, that note reports how large the conversation has become, given in tokens. A token is a short piece of text, roughly a word or part of one. Samir can keep going in the same conversation after reading it.

The figure is still worth noting. Until Claude compacts, meaning it summarizes earlier material to make room, every message sends the full conversation, so a long one uses more of his allowance and replies can take longer to start.